**Quick check: agent status history in Zoom Contact Center is a legacy report, isn't it?**

Yes. The Contact Center endpoint inventory in the partner-built Zoom plugin (`anthropics/knowledge-work-plugins`) places it in the "Reports(Legacy Reports)" tag, which has 7 operations, all GET. Three of them are agent reports under `/contact_center/analytics/agents/`:

```
GET /contact_center/analytics/agents/leg_metrics
GET /contact_center/analytics/agents/status_history
GET /contact_center/analytics/agents/time_sheets
```

The `status_history` path lists an agent's status history reports with the operation ID `listAgentStatusHistory`. Agent leg reports come from `leg_metrics` (`listAgentLegMetric`), and an agent's time sheet reports come from `time_sheets` (`listAgentTimeSheet`). The remaining four legacy operations are under `/contact_center/analytics/historical/`.